**Q: Checklist, please: new Agent Skill, built with Claude's help, start to finish.**

Seven steps. "Claude A" is the instance you author with, and "Claude B" is a fresh instance with the Skill loaded.

1. Work through a task with Claude A using normal prompting and no Skill.
2. Pick out the reusable pattern: the context that would help on similar future tasks.
3. Ask Claude A to turn that pattern into a Skill.
4. Review the draft for conciseness and cut unnecessary explanations.
5. Have Claude A improve the information architecture, meaning how the content is organized.
6. Test the Skill with Claude B on similar tasks.
7. Iterate on what you observe, returning to Claude A with specifics whenever Claude B struggles or misses something.